Before a business can file its 1099s, contractors without a W-9 on record have to supply one, according to a sample prep list from Anthropic. An EIN stored in QuickBooks is taken as evidence that the IRS form is on file. Two sample payees fall short: Bob Nguyen, and PayPal-only Northwind Design, whose full legal name must be found before the W-9 is collected. Both appear, with a link to https://www.irs.gov/pub/irs-pdf/fw9.pdf, on the "Missing W-9 action list" in the Small Business plugin's tax-season-organizer year-end 1099 example.